A handler that needs the HTTP status of a rejected Claude API call doesn't have to parse an error string in Go. The Anthropic Go SDK attaches the status, the `*http.Request` and `*http.Response` values, and the error body's JSON (available much like the SDK's other response objects) to the error it returns for any non-success status code. That error's type is `*anthropic.Error`, and the status is in its `StatusCode`.

```go
var apierr *anthropic.Error
if errors.As(err, &apierr) && apierr.StatusCode == 429 {
	println("too many requests")
}
```